A mobile game studio keeps two issue-tracker accounts, `acme-prod` and `acme-sandbox`, behind one MCP server URL. The developer wants test runs of a bug-triage agent to land in the sandbox and live runs in production.

In Claude Managed Agents, workload authorization grants (beta, available by request) let the agent authenticate as itself through a `wag` credential. For this layout, the developer creates one credential per account and puts each in its own vault. Each credential sets `aud_tenant`, the account's identifier on the authorization server. The sandbox vault's credential has this `auth` object:

```json
{
  "type": "wag",
  "mcp_server_url": "https://mcp.example.com/mcp",
  "aud_tenant": "acme-sandbox"
}
```

The production vault holds a matching credential with `acme-prod`. A session uses a single credential for any given server URL, so at session creation the developer references just the vault for the intended account.